# How to roll out Design and Slides in Claude Desktop on 3P

With Design and Slides, people who use Claude Desktop on third-party (3P) can ask Claude for a slide deck or a design, a wireframe for instance, and then edit what Claude made right in the artifact. An organization can add design systems, which are brand and style templates that Claude follows for these designs and slides. Both features start switched off and need Claude Desktop 4.16336.0 or later.

**Route 1: the Enterprise Admin Console**

1. Open **Organization settings > Desktop 3P > Capabilities**.
2. Switch on **Artifacts**, which reveals the **Design** and **Slides** switches beneath it.
3. Switch on **Design**, **Slides**, or both.
4. Click **Save changes**.

The same switches exist in a group's permission policy. For that group, the policy's settings take precedence over the organization's.

**Route 2: MDM or a bootstrap server**

Add these keys to the MDM configuration or the bootstrap response:

```json
{
  "artifactsEnabled": true,
  "artifactsDesignEnabled": true,
  "artifactsSlidesEnabled": true
}
```

If you want only one feature, omit the key of the other. Keep `artifactsEnabled` at `true`, because the Design and Slides keys have no effect without it.

**Check the network**

There are no hosts to allow for Design and Slides, apart from two cases. Allow your plugin marketplace if you provide design systems, and allow the video sites if users play videos on slides. If `disableNonessentialServices` is on, Design and Slides still work, but without videos.